**`additionalDirectories` (TypeScript) and `add_dirs` (Python) in the Agent SDK**

The Agent SDK adds directories to a session through `additionalDirectories` in TypeScript and `add_dirs` in Python. The SDK passes those directories as `--add-dir`, the Claude Code flag for adding a directory, so they load the same way: each one contributes its `.claude/skills/`, `.claude/commands/`, and `.claude/agents/`. As with the flag, these loads depend on the `project` setting source, on by default, and are restricted further by bare mode, `--safe-mode`, or a `strictPluginOnlyCustomization` policy.